**If Claude calls a fast tool and a slow tool together, it sees the fast result first, right?**

*I assumed that calling tools at the same time on the Claude Messages API already handled this. The quick call finishes in a second, so surely Claude can use it while my five-minute build continues.*

Not with ordinary tool results. Until the slow tool returns, Claude receives nothing at all, and that includes output from quicker tools it called alongside it. The build holds up the whole set.

Async tools address this gap. They are a Messages API feature in which your application answers the slow call right away, reporting that it is still running, and sends the outcome when it is ready. The conversation then continues while the build runs.